`model` is the field in the Claude Compliance API List chats response that names the model selected for a chat, for example `claude-opus-5`. Its type is string or null. A null value may appear on legacy chats that never had a model recorded, so clients reading `GET /v1/compliance/apps/chats` need to handle a missing model name.